Elevator technicians carry a troubleshooting app whose prompt header lists the technician's name, the time, the app version and which feature flags are on. To keep the system prompt stable, the developer moves that header into the opening message and still rebuilds it each request. Reasoning on Claude Opus 5.5 keeps disappearing.

Preserved thinking checks earlier messages as well as `system`, so the Claude API sees a rebuilt opening message as an edit too. Per-session and per-request facts must come out of `system` and out of the re-rendered opening message: date and time, the user or account line, working directory, environment, instruction files only the developer controls, feature flags, and model and client version.

They are announced once, in the first user turn as originally sent or in a `role: "system"` message appended after it. Later changes travel as new appended messages.